A teammate's setup notes for a school-lunch menu planner contain an address ending in `tokens.sts.global.api.aws`. A second developer, connecting the same planner to Claude from a different AWS account, is about to reuse it.

That address belongs to the other account. In Workload Identity Federation to the Claude API, the federation issuer for AWS STS is registered with the STS issuer URL, which has the form `https://<uuid>.tokens.sts.global.api.aws` and is unique to each AWS account.

Once outbound web identity federation is enabled, the right value appears in the **Get Token Issuer URL** field on the **IAM > Account settings** page of the AWS console. It can also be printed with `boto3`:

```bash
python3 -c "import boto3; print(boto3.client('iam').get_outbound_web_identity_federation_info())"
```

The developer copies that URL into the issuer's `issuer_url`.